# Configuration review: "Allow Auto mode is off, so the provider review is settled"

**Proposed change**, for Claude Desktop 19.28495.1 or later on an LLM gateway:

| Setting | Key | Value |
| --- | --- | --- |
| **Allow Auto mode** | `autoModeEnabled` | `false` |
| **Server-side Auto mode checks** | `inferenceGatewayAutoModeServerChecks` | `true` |

The author's note reads: "With Auto mode gone, nothing asks the model provider for a safety review. If something does ask and the gateway refuses, the command is blocked."

**Comment 1: the first sentence is wrong for the Claude tab.** A `false` value for `autoModeEnabled` removes Auto mode, but Claude tab sessions in **Manual** mode keep asking the provider behind the gateway for the review. For shell commands, the note does describe Code sessions in **Manual** mode correctly, since those don't ask for that review.

**Comment 2: a refusal usually doesn't block commands.** When the gateway or the provider refuses a review request from a Claude tab session in **Manual** mode, the session in most cases resends the request without asking for the review. Commands then run, and nothing has reviewed them. The exception is a group of errors such as `401`, after which the turn fails.

**Comment 3: a missing verdict usually doesn't block them either.** A verdict is the provider's decision on one action. A shell command in one of these sessions that receives none usually runs.

**Requested edit:** rewrite the note to say that Claude tab **Manual** mode sessions still request the review under this configuration, that a refused request or absent verdict usually lets commands run, and that some errors fail the turn.